**Name lookups made by the kernel itself**

Kofi, a sysadmin at a publishing house, has blocked port 53 for the account that runs Claude Code sessions and asks whether any name lookups remain to be switched off. One kind does. On a Linux VM whose self-hosted runner sits behind the self-hosted Agent Proxy (public beta), the runner egress rule allows the runner's user no DNS, and the kernel's own DNS lookups must be turned off as well:

```bash
echo 'create dns_resolver * * /bin/false' | sudo install -D -m 644 /dev/stdin /etc/request-key.d/dns_resolver.conf
```

The change has a side effect that Kofi checks against the VM's mounts: it stops SMB DFS links and NFS referrals from resolving host names. He puts the setting in the VM image or reboots before starting the runner.